The Microsoft Ads (Bing Ads) MCP inside the Microsoft Ads by Markifact plugin does several kinds of campaign work, according to Markifact's listing in the Claude marketplace. It builds Search campaigns and Performance Max campaigns, imports from Google Ads, and manages budgets, bids, keywords and negatives. It also runs reports and audits. Markifact's listing adds a condition on all of this: "Every change waits for your approval."